**Worked Example: Adding Chat to a Windows Meeting App**

A developer has a C++ application built on the Zoom Windows Meeting SDK and wants it to send and receive chat messages. The route below follows the zoom-meeting-sdk-windows skill, from the partner-built Zoom plugin in Anthropic's knowledge-work-plugins GitHub repository.

**Step 1: Locate the pieces.** For any specific feature, the skill directs the developer to two places. The controller is found in `SDK/x64/h/meeting_service_interface.h`, and the feature's header is found in `SDK/x64/h/meeting_service_components/`.

**Step 2: Apply the pattern.** The skill summarizes the sequence as Get controller → Implement listener → Use methods. In its fuller form, the developer gets the controller (singleton pattern), implements an event listener (observer pattern), and then registers and uses it. Chat needs no special architecture, since the skill holds that every feature works identically and that the headers are enough to implement any of the 35+ features once the 3 steps are understood.

**Step 3: Fill in the chat details.** The skill's Chat guide, `examples/chat.md`, covers sending and receiving messages. It also handles bold, italic and link formatting as rich text, private messages, threading, and events for file transfers.

**Step 4: Check the callbacks.** Suppose the listener is registered but none of its callbacks run. The skill's first suspect is a missing Windows message loop, which it blames for 99% of "callbacks not firing" cases and marks as the most common issue. The SDK requires a `PeekMessage()` loop, and `troubleshooting/windows-message-loop.md` shows how to implement one correctly.